An application that notices a slow-replying user halfway through a session might be tempted to lengthen the cache lifetime on the spot. On the Claude API that change has a price: the first turn sent with the longer lifetime writes the whole prompt to the cache again, once. At 100,000 tokens on Claude Opus 5.5, Anthropic recorded $0.80 USD for that turn, compared with $0.02 USD of input when the cache was read. The prompt cache duration, 5 minutes or 1 hour, is best decided when the conversation begins.